A 400 `invalid_request_error` from the Claude Messages API saying that web search is not enabled points to an organization setting. An administrator has disabled the feature in the Claude Console, and the request included the tool anyway. Code that only inspects search result blocks for error codes will miss this case, because the whole request fails instead. The place to check is the web search tool's setting at platform.claude.com/settings/capabilities.